`/workspace` is a typical working directory for a self-hosted Claude Managed Agents (beta) worker, and it has to exist before the worker starts. On a new host, create it and grant write access to the user the worker runs as. macOS is an exception: its root volume is read-only, so `mkdir` cannot create `/workspace`. Create `~/workspace` there, and give the worker the full path printed by this command, since the SDK does not expand `~`:

```bash
echo ~/workspace
```